`CLAUDE.md` and `.claude/commands/` are the parts of the Agent Battle workshop (in Anthropic's `anthropics/cwc-workshops` repository) that support Claude Code. `CLAUDE.md` is a troubleshooting playbook that Claude Code reads. The `.claude/commands/` directory defines two slash commands typed at the Claude Code prompt:

```
/cwc-setup
/cwc-fix
```

The first installs dependencies, starts the local Minecraft server and bot, and connects the bot to the event relay. The second is the command to use if anything breaks.